Amazon Bedrock supports client-side fallback in beta on the Messages API. Client-side fallback is the Claude SDK middleware that sends a refused request on to the next model in your list. The supported models on Amazon Bedrock are Claude Fable 5.1, Claude Mythos 5.1, Claude Fable 5, Claude Mythos 5, Claude Opus 5.5, Claude Opus 5, Claude Sonnet 5.5, and Claude Haiku 5.5. Amazon Bedrock (bedrock-runtime) has a separate list of its own.